**Q: Direct Anthropic API connection, Claude Code auto mode. Can I pick whether the classifier runs on the server or locally?**

Use the `CLAUDE_CODE_AUTO_MODE_SERVER` environment variable. Claude Code 2.1.281 changed it to also apply on a direct Anthropic API connection. A value of `1` opts in to the server-side auto mode classifier, and a value of `0` opts out:

```bash
export CLAUDE_CODE_AUTO_MODE_SERVER=1   # opt in to the server-side classifier
export CLAUDE_CODE_AUTO_MODE_SERVER=0   # opt out
```

Opting out has a cost worth weighing. With `0`, auto mode relies on the local classifier, and that local classifier then counts toward usage.